After an identity provider rotates its signing key, Workload Identity Federation (WIF) exchanges on Claude Platform can fail with `401 authentication_error`, because the JWT is signed with a key Anthropic does not have. An outdated key set or a failed fetch of it produces the same status. Issuers in `inline` mode need the rotated keys added to the issuer. For `discovery` and `explicit_url` issuers, the thing to verify is port 443 reachability of the key endpoint. The key set involved in each case is the issuer's JSON Web Key Set, or JWKS.